Between claiming a work item and acknowledging it, a self-hosted Claude Managed Agents worker (beta) normally leaves few or no items waiting: the worker helpers send the acknowledgment ahead of processing. If a worker hangs in that gap, the count of claimed but unacknowledged items stops returning to zero. Set the alert on a sustained non-zero reading of that count, which the work queue stats expose as `pending` (`Pending` for C# and Go).